A `low`/`medium` effort split on Claude Opus 5.5 is an alternative to delegating to Claude Haiku 5.5 subagents. Anthropic modeled it as a straight line between the two single-model results of its October 2026 coding benchmark on Claude Managed Agents; it was calculated and never run. At equal cost, the subagent configuration with a delegation prompt passed 0.5 percentage points more than the line (interval: 2.3 fewer to 3.2 more), and without the prompt 1.1 more (1.2 fewer to 3.3 more). Neither result is above or below the line.